**What does "organization" mean in "organization webhook endpoint"?**

*I always thought of webhook endpoints as belonging to a workspace. Is the organization version in the Claude API just another name for that?*

It's a different kind of ownership. An organization webhook endpoint belongs to the organization itself and not to one of its workspaces. The Claude API represents it as the `BetaOrganizationWebhookEndpoint` object, which is what you get back from `GET /v1/organizations/webhooks/{webhook_endpoint_id}`.

As the `Beta` prefix suggests, the feature is in beta. Requests need the header `anthropic-beta: webhooks-2026-10-07`, Anthropic has to turn it on for your organization, and it isn't available to organizations with HIPAA readiness enabled.